**Legacy ZDR organizations: Standard data retention and Accept**

Legacy zero data retention (Legacy ZDR) changes how a Claude Platform organization attaches a customer-managed encryption key (CMEK) to a workspace, at two points. Right after choosing the workspace on the Data retention page, select **Standard data retention**; this makes **Encryption key** appear. Then, having clicked **Save**, click **Accept** on the data retention terms. As in any organization, attaching the key can't be undone.